An escape-room company merged two projects, and a Claude service account still bears the old project's name. A federation rule targets that account, and the developer wants the rule moved to the renamed account before the original goes away.

The Anthropic Terraform provider treats a new name as a replacement of the service account. The setting that controls the order goes on the account:

```hcl
lifecycle { create_before_destroy = true }
```

With it, Terraform creates the new account and updates the federation rule first, and archives the old account afterward. The full sequence has four steps:

1. Add the lifecycle setting to the service account.
2. Set `deletion_protection = false`, and apply that change alone.
3. Edit the name, and apply.
4. Set `deletion_protection = true`, and apply once more.